With four people on his team and the month just ended, an accounting lead at a construction firm wants to know which jobs he can hand out right away without anyone waiting on anyone else. The close-management skill in Anthropic's finance plugin answers with a dependency map, which organizes tasks by what must complete before the next can begin. It has five levels, each depending on completion of the one before.

Level 1 tasks have no dependencies and can start immediately at T+1, the first business day after month-end. There are seven: cash receipts/disbursements recording, bank statement retrieval, payroll processing/accrual, the fixed asset depreciation run, prepaid amortization, accounts payable (AP) accrual preparation and intercompany transaction posting. He can assign all seven that morning. Work such as bank reconciliation sits in Level 2 and depends on Level 1 being complete.